**Content scanning as a gate on served-version changes**

Content scanning, when an organization has it on, restricts what `POST /v1/organizations/plugins/{plugin_id}` in the Claude Enterprise Plugins API can select. The `served_version_id` must name a version that members can be served. Other versions are turned away with `409 scan_pending` or `400 scan_failed`. The endpoint can also return `503`, which is usually temporary, for example when a scan result is unavailable. For a `503` that persists, the options are a different version or contacting support.